**Q: C# dev here, teammate's on PHP. The snake_case cache counters from Claude examples don't match what we see in our SDKs. What are they named?**

A: The two prompt caching counters in the response usage keep their meaning, and only the casing changes by language:

| Claude API name | Java, PHP | C#, Go |
| --- | --- | --- |
| `cache_creation_input_tokens` | `cacheCreationInputTokens` | `CacheCreationInputTokens` |
| `cache_read_input_tokens` | `cacheReadInputTokens` | `CacheReadInputTokens` |

You use the capitalized form in C#, and your teammate uses the lowercase-first form in PHP. The creation field counts tokens written to the cache when a new entry is created, and the read field counts tokens retrieved from the cache for that request. If both are 0, the prompt wasn't cached, likely because it's below the model's minimum length.